**Which role each part of the conversation takes**

An open-source maintainer is building a chat bot that runs a slow test suite on request. She is unsure how to record the exchange: who "says" the test output, and in what form?

Anthropic's Python tutorial for async tools on the Claude Messages API, where slow calls run in the background, covers this scenario with `claude-opus-5-6`. The history begins with a single `user` message:

```python
messages: list[MessageParam] = [
    {
        "role": "user",
        "content": "Run the tests of the api package and tell me what failed.",
    }
]
```

Each non-empty response from Claude is stored under the `assistant` role:

```python
messages.append({"role": "assistant", "content": content})
```

Tool output travels under the `user` role. The content of that message is a list of `tool_result` blocks, each tied to its call by `tool_use_id`. Her loop calls the API directly, since the SDK's tool runner doesn't support async tools.